# Questions about how Claude Managed Agents sessions and threads end

**Does an idle session count as ended?** No. In Claude Managed Agents (beta), `session.status_idle` means that the agent finished its current task and is waiting for input, with `stop_reason` giving the cause. While the agent is processing, the status event is `session.status_running`.

**Which events report trouble?** A processing error produces `session.error`, which includes a typed `error` object with a `retry_status`. After a transient error, `session.status_rescheduled` shows that the session is retrying automatically.

**What does `session.status_terminated` mean?** The session ended, for one of two reasons: an unrecoverable error occurred, or the session was archived.

**How does deletion appear?** It appears as `session.deleted`. Any active event stream ends, and no more events come from that session.

**Why does deletion matter for stored data?** A session is a stateful resource, and its transcript persists until you delete it. Claude Managed Agents is not eligible for zero data retention (ZDR). The exception is self-hosted Managed Agents under Legacy ZDR.

**How does a single thread's end appear?** The event is `session.thread_status_terminated`, and the thread then takes no further input. Archiving and unrecoverable errors are example causes. An advisor thread also terminates once its consultation is over.

**Must my code archive the threads of a workflow run?** No. The server archives those threads itself.